**Pay, structure and workforce questions in the HR Plugin**

A question about how base, equity or total comp compares with market data falls to the `compensation-benchmarking` skill. Planning headcount, designing an org or optimizing how teams are structured belongs to `org-planning`. Attrition trends, engagement signals, diversity metrics and similar workforce data are analyzed by `people-analytics`. All three ship in Anthropic's HR Plugin (`human-resources`) for Cowork and Claude Code, and Claude draws on them automatically when they apply.